Putting the session ID first is right for two of the three Java methods that manage a Managed Agents session's resources, its attached items such as files. Those two are `resources().add(session.id(), ...)` and `resources().list(session.id())`, reached through `client.beta().sessions()` in the Anthropic Java SDK's beta API. Detaching follows another layout: the resource ID leads and the session ID moves into the params, giving `resources().delete(resource.id(), ResourceDeleteParams.builder().sessionId(session.id()).build())`.